The maintainers of an open-source charting library have an agent that triages GitHub issues at night through an MCP server they trust. Each morning it is stuck waiting on its first GitHub call. In the Claude Managed Agents API (beta), MCP toolsets default to the `always_ask` permission policy, so each call waits for approval.

To let the tools run without confirmation, declare the server and give its `mcp_toolset` entry `always_allow`. In Python:

```python
agent = client.beta.agents.create(
    name="Issue Triager",
    model="claude-opus-5-6",
    mcp_servers=[
        {"type": "url", "name": "github", "url": "https://mcp.example.com/github"},
    ],
    tools=[
        {"type": "agent_toolset_20260401"},
        {
            "type": "mcp_toolset",
            "mcp_server_name": "github",
            "default_config": {
                "permission_policy": {"type": "always_allow"},
            },
        },
    ],
)
```

The `mcp_server_name` must match the server's `name`. This policy also covers tools the server adds later, so use `always_allow` only for an MCP server that you trust.